# `base.py` and `result.py` in the computer-use-best-practices tools

`base.py`, in the `computer_use/tools/` directory of the computer-use-best-practices project in anthropics/claude-quickstarts, defines the `Tool` abstract base class (ABC) and `ToolCollection`. In the same directory, `result.py` defines `ToolResult` and adds helpers for image and document content blocks.

```
computer_use/
  tools/
    base.py             Tool ABC + ToolCollection
    result.py           ToolResult + image/document content-block helpers
```